**Q: Experienced with the Zoom Video SDK for Web, but I haven't changed resolution mid-call. How do I switch a tile that is already playing to another quality?**

Re-attach it. The video-rendering guide in the Zoom plugin for Claude detaches each participant's video, attaches it again at the new quality, clears the container and appends the new element:

```javascript
async function updateVideoQualities() {
  const participants = client.getAllUser().filter(p => p.bVideoOn);
  const quality = getQualityForLayout(participants.length);

  for (const participant of participants) {
    await stream.detachVideo(participant.userId);
    const element = await stream.attachVideo(participant.userId, quality);

    const container = document.getElementById(`video-${participant.userId}`);
    if (container) {
      container.innerHTML = '';
      container.appendChild(element);
    }
  }
}
```

`getQualityForLayout()` is the guide's own helper, which maps a participant count to a `VideoQuality` value. The count passed here includes only participants whose `bVideoOn` is true, meaning those with video on.